The header of `prefix_diff.py`, the Python script that compares consecutive captured Claude API requests for preserved thinking (the check on replayed reasoning in models such as Claude Fable 5.2), lists the smaller cases that its prefix comparison ignores. Examples are a tool field left at its default and one turn split into several messages. Key order and the `thinking` blocks themselves are ignored as well. The sequence of those blocks is still examined separately, by the `CHAIN-BREAK` line.